Claude for Excel is the spreadsheet add-in in Claude for M365, the set of Claude-powered add-ins that work inside Microsoft 365 apps. It can both read and write five kinds of workbook content: cells, formulas, formatting, pivot tables, and charts. A user with a workbook open can chat with Claude about it and ask Claude to look at any of these elements or to change them, all from within Excel.